# Briefing: `n_latent`, `n_layers` and `max_epochs` in scvi-tools Troubleshooting

A few parameters recur across the troubleshooting guide of the scvi-tools skill in Anthropic's Bio-Research plugin (GitHub repository anthropics/knowledge-work-plugins). `n_latent` sets the latent dimensions of an scVI model, `n_layers` is lowered to reduce its complexity, and `max_epochs` is raised to train longer.

**Dataset size.** One of the guide's convergence fixes is to match the model to the number of cells in the AnnData object `adata`.

```python
# Small data (<10k cells): smaller model
model = scvi.model.SCVI(adata, n_latent=10, n_layers=1, dropout_rate=0.2)

# Large data (>100k cells): can use larger model
model = scvi.model.SCVI(adata, n_latent=30, n_layers=2)
```

**Training length.** The call `model.train(max_epochs=400)` appears for two symptoms. The first is training that doesn't converge, which the guide ties to insufficient epochs, poor hyperparameters or data issues. In that case it also plots `model.history['elbo_train']` and `model.history['elbo_validation']` to inspect the ELBO training curves by epoch. The second symptom is batches that don't mix.

**Latent dimensions in integration.** The guide moves `n_latent` in opposite directions for opposite failures. Unmixed batches, caused by too few shared features, strong biological differences or technical issues, call for `n_latent=50`. Other fixes for that case are a check of gene overlap between batches and more highly variable genes, chosen with scanpy's `sc.pp.highly_variable_genes(adata, n_top_genes=4000, batch_key="batch")`. Over-correction, where too much variation is removed and biological signal is lost, calls for reduced capacity at `n_latent=10`. Its alternatives are `scvi.model.SCANVI.from_scvi_model(scvi_model, labels_key="cell_type")` and categorical covariates instead of `batch_key`.